Vaisala Xweather, a Claude marketplace plugin, covers tropical weather with four tools. Two are about the present: `xweather_get_current_active_tropical_systems` and `xweather_get_current_tropical_storms_near_location`. A third, `xweather_get_tropical_cyclone_detail`, is named for detail on a tropical cyclone. The fourth, `xweather_get_historical_tropical_cyclones`, looks at the past and is also one of the plugin's historical tools.